# Design note: identity and inheritance of Claude Code background sessions

A Claude Code background session is a full conversation that runs without a terminal attached, managed from agent view (`claude agents`, research preview). Four changes in v2.1.257 and v2.1.260 settled which session is which and what it inherits.

**One conversation, one listing.** Version 2.1.260 changed what other sessions see after a conversation is backgrounded. Their agent listing shows it once, as its background session, and their messages stop reaching the terminal it left. Previously that terminal could linger as a second interactive session under the conversation's name, and a session that had messaged the conversation before the move kept delivering there.

**A visible sender.** A background session can hold a cross-session message, one sent by another session, for the user's approval. Version 2.1.257 made its `Needs input` row show `approve message from`, with the sender's address and the name the sender claims. The older row changed group but kept its previous text, naming neither message nor sender.

**Original or copy.** With v2.1.257, this command either continues the session under its own ID, or starts a copy under a new ID and prints a `note:` line giving the reason:

```bash
claude --resume <session-id> --bg
```

`--continue`, a bare `--resume`, and `--resume` with a name or path start a copy with the same note. Earlier versions always made a copy under a new ID, silently.

**Permission mode.** For a session dispatched from an agent view opened with `←`, v2.1.257 gave priority to the target directory's `permissions.defaultMode`. The mode of the session the user came from applies only when the directory sets none. Before, the originating mode always won and overrode the directory's setting.